**Q: I assume initiating-coverage generates the Word report with a Python library?**

It says the opposite. For Task 5 (Report Assembly), the initiating-coverage skill in Anthropic's anthropics/financial-services repository states: "Use Claude's DOCX and XLSX skills (NOT Python libraries)". After verifying prerequisites, Claude is to load the detailed instructions in `references/task5-report-assembly.md`. The built-in DOCX skill creates and manipulates the Word document, the XLSX skill reads the Excel data from Task 2 (financial model) and Task 3 (valuation), and the Read tool reads the Task 1 (company research) and Task 3 markdown files. The skill also calls for actual file operations, meaning reading the .md, .xlsx and .png files and writing the .docx file.